**Making web search results relevant to where the user is**

When an application built on the Claude API knows where its user is located, it can pass that information along so that web search provides more relevant results. The location is described in an object inside the web search tool definition. For version `web_search_20250305` in the beta Messages endpoint, this object goes in the `user_location` field, which is optional and has the type `BetaUserLocation`.